Chloe's support agent follows a changing set of chat channels. In her prototype every channel shares one stream, so adding a channel means tearing the stream down, and an error never clearly belongs to one channel.

Push delivery in the Model Context Protocol Events extension avoids this. SEP-3415 (created 2026-10-05, Final) uses a dedicated `events/stream` request per subscription and not a `subscriptions/listen` filter. The Tasks extension differs: it delivers `notifications/tasks` through a `taskIds` field on that filter.

A push subscription has its own arguments, cursor, `maxAgeMs` (the replay time floor), confirmation, gap signal, heartbeat cursor and termination error. A dedicated request keeps all of these scoped to one JSON-RPC request. Chloe opens one `events/stream` for each channel, and adds or removes a subscription without reopening a stream that carries other notifications.